The `demand-draft` command in the litigation-legal plugin of Anthropic's claude-for-legal repository does not stop when a demand letter has been drafted. It goes on to assess the demand's materiality and offers to create a matter, which is an item tracked in the counsel's portfolio. The heuristic that it uses for the materiality assessment comes from the house file at this path:

```
~/.claude/plugins/config/claude-for-legal/litigation-legal/CLAUDE.md
```